**We sometimes fall back to another vendor's model for a turn. I've assumed that this ruins Claude's earlier thinking blocks once we return to the Claude API. Does it?**

It does not, under two conditions. Append the other model's turn after the existing history as an ordinary assistant message, holding `text` and `tool_use` content and no `thinking` blocks. Also leave everything earlier exactly as it was. Preserved thinking's prefix check verifies that the conversation before each `thinking` block is unchanged, and a turn added at the end alters nothing ahead of the existing blocks, so they remain valid. Later reasoning holds up as well: thinking that Claude Fable 5.1 produces after such a non-Claude turn stays valid.